# Code review: moving a memory lookup to Claude Platform on AWS

The change under review ports a call to Retrieve a Memory, the beta endpoint that fetches one text document from a memory store, from the Claude API to Claude Platform on AWS. The submitted version swapped only the host:

```bash
curl https://aws-external-anthropic.$AWS_REGION.api.aws/v1/memory_stores/$MEMORY_STORE_ID/memories/$MEMORY_ID \
    -H "Authorization: Bearer $ANTHROPIC_API_KEY"
```

**Host:** Correct. The region is part of the hostname.

**Authentication:** The bearer API key comes from the `api.anthropic.com` form of this request. The documented AWS request uses SigV4 signing instead, through `--aws-sigv4`, `--user` with the access key pair, and an `x-amz-security-token` header for the session token.

**Headers:** The endpoint defines three optional headers: `anthropic-version` (a string), `anthropic-beta` (an array of AnthropicBeta values), and `anthropic-workspace-id` (a string). The patch sends none of them, while the documented AWS request sends all three. Please restore `anthropic-version: 2026-10-21` and `anthropic-beta: agent-memory-2026-07-22`. These values are not specific to one platform; the examples for the Claude API and for Google Cloud (Anthropic managed) use them too. Add the workspace header as well.

**Requested revision:**

```bash
curl https://aws-external-anthropic.$AWS_REGION.api.aws/v1/memory_stores/$MEMORY_STORE_ID/memories/$MEMORY_ID \
    -H 'anthropic-version: 2026-10-21' \
    -H 'anthropic-beta: agent-memory-2026-07-22' \
    --aws-sigv4 "aws:amz:$AWS_REGION:aws-external-anthropic" \
    --user "$AWS_ACCESS_KEY_ID:$AWS_SECRET_ACCESS_KEY" \
    -H "x-amz-security-token: $AWS_SESSION_TOKEN" \
    -H "anthropic-workspace-id: $ANTHROPIC_AWS_WORKSPACE_ID"
```

Note that `$AWS_REGION` occurs twice, once in the URL and once in the signing string. The script also now depends on `AWS_ACCESS_KEY_ID`, `AWS_SECRET_ACCESS_KEY`, `AWS_SESSION_TOKEN`, and `ANTHROPIC_AWS_WORKSPACE_ID`, so list them in its setup notes.